# Design note: restrictions and exceptions in Claude Code managed settings

Managed settings are the Claude Code settings an organization deploys. This note sorts the keys for a proposed deployment into those that narrow what runs and those that let a specific feature through.

## Narrowing

*Hooks.* `allowManagedHooksOnly` is managed-only and runs only the hooks the organization deploys. A separate key, `allowedHttpHookUrls`, limits which URLs HTTP hooks can target. It can go in any settings file, managed included.

*Permissions.* `allowManagedPermissionRulesOnly`, also managed-only, limits which permission rules from developers' settings apply.

*Channel plugins.* Claude Code has a default allowlist of channel plugins that can push messages. The managed-only `allowedChannelPlugins` replaces that default, so our list should name each plugin we want permitted.

## Ordering

`appendPlugins` runs the organization's mods after every mod a user installs. Its scope is user or managed settings, and we plan to deploy it as managed.

## Letting features through

Each of the following is managed-only and tied to a particular condition.

| Condition | Key | Effect |
| :- | :- | :- |
| A `managed-mcp.json` is deployed | `allowAllClaudeAiMcps` | Loads the claude.ai connectors Claude Code fetches itself |
| A `managed-mcp.json` is deployed | `allowClaudeInChromeWithManagedMcp` | Lets the built-in Claude in Chrome server run |
| Managed settings require the sandbox | `allowMobileSimulatorToolsOutsideSandbox` | Lets Claude use the desktop iOS Simulator pane |

The two MCP keys are decided one at a time, since connectors and the Chrome server each have their own setting.